**`sandbox.network.allowAllUnixSockets` and `sandbox.network.allowUnixSockets` with the inbox socket**

`sandbox.network.allowAllUnixSockets` and `sandbox.network.allowUnixSockets` are the Unix-socket settings of the Claude Code sandbox. In a sandboxed session, they control whether a Bash command running inside the sandbox can reach the session's inbox socket. That socket is the endpoint where other sessions on the machine deliver cross-session messages, and where a script can post a message into its own session.